**Error-free requests don't finish a Claude Opus 5.6 migration**

After a move from Claude Opus 5.5, every request might succeed and the application could still act differently. Eight areas deserve a look even then: how much thinking an effort level produces, when thinking summaries arrive, switching models, using several accounts, compaction, context editing, tool calls, and working style. These are Claude Opus 5.6's behavior differences. They stand apart from its breaking changes, which mostly announce themselves through errors from the API.